**Code Review blocked by IP restrictions**

Restricting access by IP address in a GitHub Enterprise Cloud organization may leave the Claude GitHub App unable to reach repositories. Code Review for Claude Code, the pull request reviewer on Team and Enterprise plans, relies on that app. No addresses have to be entered by hand, because the app already registers its IP ranges. The remedy is to turn on IP allow list inheritance for installed GitHub Apps in the GitHub enterprise settings.